Cowork's OpenTelemetry logging and Claude Code monitoring stream per-event telemetry to a collector that you run, as activity occurs. The telemetry includes token, cost, and host metadata. Anthropic's Compliance API works differently: on request, it returns per-session transcripts that Anthropic has retained, and it works with your existing Compliance Access Key.